`stop_reason` appears twice in a streamed Claude Messages API response. In `message_start` it is `null`. The real value comes near the end, in the `message_delta` event that precedes `message_stop`. An example stream in which `claude-opus-5` calls a `get_weather` tool reports `tool_use`, while one in which `claude-opus-5-6` thinks and then answers in text reports `end_turn`:

```sse
event: message_delta
data: {"type": "message_delta", "delta": {"stop_reason": "end_turn", "stop_sequence": null}}
```

Clients should run tool calls only when the stop reason is `tool_use`.